`allowedWorkspaceFolders` is the Claude Desktop key that lists the allowed roots for Code sessions, and it is meant for the folders that Claude works in. Plugin folders should stay out of it, because a plugin's folder holds hooks and commands that Claude Code runs. For qualifying plugins, Claude's Read, Grep, and Glob tools can already read the install folder when it is outside the list, while the Write and Edit tools are refused there.